A procurement specialist on Claude Enterprise wants to pass his vendor-comparison skill (a packaged workflow for Claude) to a coworker, but he sees no "Share" button. The button appears only after an owner opens Organization settings > Plugins & skills, clicks the "Policy" tab, and enables at least one of the sharing toggles.

The defaults vary. The Skill sharing toggle is on by default for Team plans and for Enterprise plans that haven't set a skills preference. For organizations with HIPAA readiness or other regulated configurations, skills and skill sharing are off by default, and an admin can enable them. The toggle for sharing with groups, which is Enterprise only, is also off by default.

If the organization uses custom roles, his role must also have the Share skills with groups capability enabled. His next step is to check with the organization owner.